Tomasz maintains a search tool over his team's source code. Before processing every file, he wants to see what Claude writes for one snippet. The Claude Cookbook guide "Enhancing RAG with Contextual Retrieval" (published September 13, 2024) runs this kind of trial in Python. Its technique, Contextual Embeddings, has Claude write a short description that places a chunk within its document before the chunk is embedded.

The guide's `situate_context(doc, chunk)` function takes two strings, the full document and one chunk. It sends both to Claude with `client.messages.create` and returns the whole response object, so the description has to be read from `response.content[0].text`:

```python
jsonl_data = load_jsonl("data/evaluation_set.jsonl")
doc_content = jsonl_data[0]["golden_documents"][0]["content"]
chunk_content = jsonl_data[0]["golden_chunks"][0]["content"]
response = situate_context(doc_content, chunk_content)
print(f"Situated context: {response.content[0].text}")
```

`load_jsonl` is the guide's helper for reading its evaluation set. Tomasz can pass his own file and snippet instead.